**Public versus private names in anthropic-sdk-rust**

The CLAUDE.md contributor guide in Anthropic's anthropic-sdk-rust repository defines "public" by reachability. Anything a user can get to without going through a private or internal name is public, whether or not it is documented. New things therefore start private and are made public on purpose. When only the SDK uses a constant, an option or a helper (hand-written code built on the generated client), it stays private, even if exposing it would be convenient.